**Q: My team keeps sliding into DMs even for ordinary, non-sensitive work. Why does that happen, and what helps?**

The usual cause is discomfort, according to Anthropic's article on Slack's human-agent teams. Once genuinely sensitive material is walled off, the main reason work retreats into direct messages is not secrecy but unease about being seen mid-process. The article therefore says psychological safety should drive the line between public and private. People should feel confident doing everyday work in the open, including rough drafts and half-formed questions, and trust coworkers to meet it in good faith. Such openness compounds over time. As Slack Chief Product Officer Jaime DeLanghe puts it, "you gain trust by giving trust."